The k12-check-for-understanding skill, in Anthropic's k12-teacher-skills repository, builds a math Check for Understanding of 1–3 formative items plus a teacher guide. Its Step 4, "Build the check," sends Claude to the build section of the subject file, which for math is `references/math.md`. That build section covers five things: coherence-map analysis, documented errors prioritized against the learning component the teacher confirmed, the misconception-to-stem map, item design by rigor, and teacher-facing notes. A learning component is one separable idea within a standard.